`/ai-governance-legal:ai-inventory` is a command in the `ai-governance-legal` plugin of Anthropic's claude-for-legal repository. It manages an EU AI Act per-system inventory and has five subcommands:

```
/ai-governance-legal:ai-inventory [list | add | edit | classify | show]
```

For each system, the inventory tracks a risk tier and a role. The roles are provider, deployer, importer, distributor, authorized rep and product manufacturer.